**Q: Can the ai-governance-legal policy-starter skill give me a clean, final-looking AI policy that it vouches for as legally sufficient?**

Neither is on offer under the skill's instructions. Claude is told not to produce a finished-looking policy. The header ("DRAFT FOR INTERNAL LEGAL REVIEW — NOT FOR DISTRIBUTION"), the reviewer note above it and the `[review]` flags marking choice points are the signal that the document is a draft, and the skill says, "Do not soften them." A separate rule tells Claude not to promise legal sufficiency. In the words of the skill, which is published in Anthropic's claude-for-legal repository, the draft is "a starting point for attorney review, not a tested policy."